# Briefing: Requirements and Warnings in the Zoom Plugin's Quick Start

The Hello World Zoom App quick start, part of the partner-built Zoom plugin for Claude, marks several items as prerequisites, requirements or critical warnings. They are collected here by the stage at which they matter.

**Before building.** A developer needs Node.js 18+ and an ngrok account, for which the free tier is enough. The app registered in the Zoom Marketplace has to be of type "Zoom App".

**In Zoom's embedded browser.** According to the quick start, the session cookie must use SameSite=None to work in the browser embedded in Zoom. The example's cookie-session settings pair `sameSite: 'none'` with `secure: true` and give the cookie a `maxAge` of 24 hours.

**For Marketplace approval.** The quick start states that OWASP security headers are required. Its Express middleware sets four of them:

| Header | Value |
|---|---|
| `Strict-Transport-Security` | `max-age=31536000` |
| `X-Content-Type-Options` | `nosniff` |
| `Content-Security-Policy` | `frame-ancestors 'self' zoom.us *.zoom.us` |
| `Referrer-Policy` | `same-origin` |

**In the frontend script.** The page loads the Zoom Apps SDK from `https://appssdk.zoom.us/sdk.js`. A comment labeled CRITICAL warns that declaring `let zoomSdk` produces a SyntaxError. The example avoids the problem by storing the SDK object under another name:

```html
<script src="https://appssdk.zoom.us/sdk.js"></script>
```

```javascript
// CRITICAL: Do NOT use "let zoomSdk" - causes SyntaxError
let sdk = window.zoomSdk;
```